# Troubleshooting memory stores in the Anthropic Terraform provider

These cases concern `anthropic_beta_memory_store`, the resource that manages a container for agent memories.

**The directory name differs from the store's name.** A session derives the directory under `/mnt/memory/` from `name` by lowercasing it and turning every run of characters that are not ASCII letters or digits into one hyphen. For the exact path, read `mount_path` on the session's memory store resource.

**The agent knows nothing about a metadata tag.** This is expected. `metadata` is a map of strings for the owner, used for details such as the end user a store belongs to, and the agent doesn't see it. The limits are 16 pairs per store, 1 to 64 characters per key and 512 characters per value.

**A new session can't attach the store.** Check the read-only `archived_at` attribute. It is `null` for a store that was never archived and otherwise shows the archiving time in RFC 3339. An archived store refuses new sessions, new or updated memories, and updates to itself, and archiving is irreversible. Its memories can still be read or deleted, their versions can be redacted, and the store can be deleted.

**The API no longer accepts a beta value.** The `anthropic-beta` header carries `agent-memory-2026-07-22` in every case, plus the provider's `betas` and the resource's optional `betas` list. Fix the list, then run `terraform apply -refresh=false`. A change confined to that list updates the resource in place.

**The store exists but Terraform doesn't manage it.** Import it by its memory store ID:

```shell
terraform import anthropic_beta_memory_store.example_beta_memory_store '<memory_store_id>'
```